What survives when your key's host service is down for an afternoon? Everything stored earlier on Claude Platform remains unchanged, while records that Anthropic couldn't encrypt during those hours aren't kept. This is the data impact of an unreachable key management service (AWS KMS, Google Cloud KMS, or Azure Key Vault) on a workspace that uses a customer-managed key (CMEK), meaning an encryption key that you hold yourself.